"Drive CX Workflows" is the tagline on the Claude marketplace page at claude.com/marketplace/plugins/adobe-marketing-agent. Someone who wants to bring this plugin into Claude can do so from that page, using the link labeled "Add to Claude", which opens in a new tab. The plugin presented there under that tagline is named Adobe CX Enterprise Coworker.